A mobile developer already has chat access working in his terminal assistant and wants the same in his code editor. He is about to paste the same settings across.

The Slack plugin gives a separate configuration for each tool. Cursor's configuration for the Slack MCP server, Slack's hosted server for agents, looks like this:

```json
{
  "mcpServers": {
    "slack": {
      "url": "https://mcp.slack.com/mcp",
      "auth": {
        "CLIENT_ID": "3660753192626.8903469228982"
      }
    }
  }
}
```

Both versions define a `slack` entry under `mcpServers` with the same URL. The sign-in part differs. Cursor uses an `auth` block containing `CLIENT_ID`, while Claude Code's `.mcp.json` uses an `oauth` block:

```json
"oauth": {
  "clientId": "1601185624273.8899143856786",
  "callbackPort": 3118
}
```

The two client IDs are different values as well. For Cursor he should use the first block shown here, save it and click the connect button.